A developer who maintains an official Model Context Protocol (MCP) SDK has been messaging maintainers of other languages one by one to compare release plans. It is slow, and he suspects there is a shared place for this.

The MCP SDK Working Group provides it. The group holds a biweekly working session of 45 minutes, devoted to release coordination, tier reviews, and cross-SDK design. His release-planning questions match the first of those purposes. Communication also happens in two written venues. One is the `#general-sdk-dev` channel on Discord. The other is the SDK Working Group category in GitHub Discussions on the modelcontextprotocol/modelcontextprotocol repository, at github.com/modelcontextprotocol/modelcontextprotocol/discussions. He can post his question in either venue in place of the individual messages.